Clicking the icon that appears beneath a prompt that worked well is one way to keep that prompt for reuse, and what it saves can be put on a schedule too. The result is called a shortcut. This method applies to people who still have the classic side panel in the Claude in Chrome extension; without that panel, the route is to ask Claude to save the prompt as a skill.